**Aren't MCP servers and skills basically the same thing on an agent? Both seem to be add-ons.**

They do different jobs and have different limits. Both are optional arrays passed to `agents.create()` in Claude Managed Agents.

`mcp_servers` lists MCP server connections, which give the agent standardized third-party capabilities such as GitHub or Asana. An agent can have at most 20 servers, and each needs a unique name, so two connections can't share one.

`skills` supplies customized best-practices context with progressive disclosure. An agent can have up to 500 skills.

Reaching an outside service calls for an entry in `mcp_servers`, while guidance on how your team wants the work done belongs in `skills`.